**How is the documentation for the zoom-cobrowse-sdk skill laid out?**

The skill, which covers the Zoom Cobrowse SDK within the partner-built Zoom plugin in anthropics/knowledge-work-plugins, keeps its files in a directory named `cobrowse-sdk/`. At the top level, `SKILL.md` is the entry point and `get-started.md` is the step-by-step setup guide. Four folders sit beneath. `concepts/` covers the two roles pattern, session lifecycle, JWT authentication and distribution methods. `examples/` holds working examples, such as customer and agent integration. `references/` contains API, settings, event and error references, plus crawled copies of official Zoom docs. `troubleshooting/` covers common issues, error codes, CORS and CSP (cross-origin and Content Security Policy setup), and browser compatibility.